**Q: I've got a 700k-word archive and a Claude model with a 1M-token window. Will it fit?**

On the current Claude tokenizer, probably not. That tokenizer was introduced with Claude Opus 4.7, and on it 1M tokens corresponds to roughly 555k words, or about 2.5M Unicode characters. A 700k-word archive is well above that estimate. The more generous ratio of about 750k words per 1M tokens applies to models that came before the current tokenizer. Both figures are approximations, so check which tokenizer generation your model belongs to and size the archive against 555k words if it uses the current one.